Code Review in Claude Code scales its effort with the pull request (PR) it is examining. A large or complex change gets more agents and a deeper read, while a trivial change gets a lightweight pass. Anthropic says that, based on its testing, the average review takes around 20 minutes.